**My shell has `CLAUDE_CODE_USE_VERTEX` set. Which provider does that make me, and what's missing from Claude Code?**

That variable puts you on Google Cloud (Google managed), which Google operates as part of Google Cloud's Agent Platform, formerly Vertex AI. It's distinct from Google Cloud (Anthropic managed), which uses `CLAUDE_CODE_USE_ANTHROPIC_GOOGLE_CLOUD`.

These Claude Code features are unavailable to you:

- Features that require a Claude subscription, such as cloud sessions, Remote Control, and voice dictation (Desktop is partly supported via Claude Desktop on 3P)
- The deprecated Advisor
- Channels
- The analytics dashboard
- Server-managed settings
- The `/design-sync` and `/import` commands